**Q: So my engineering director wants a weekly slide on Claude Code: how often people open it, how much code it changes, whether its tool actions get accepted. We're on the Claude Platform. Can I script this?**

A: Yes, with the Claude Code Analytics API, which tracks Claude Code sessions, code changes, and tool usage for organizations that use the Claude Platform. It reports daily metrics for each user: sessions, lines of code, commits, pull requests, tool acceptance, and estimated cost by model. Sessions answer "how often," the lines, commits, and pull requests describe code changes, and tool acceptance covers the last item.

Authenticate with a Console Admin API key (`sk-ant-admin01-...`). If you aren't an organization admin, ask one to create it on the Admin keys page in the Claude Console.